# Questions and answers: `ant` on Claude Platform on AWS

**What is the minimal setup for the `ant` CLI?**
Name a region and a workspace:

```sh
export AWS_REGION=us-east-1
export ANTHROPIC_AWS_WORKSPACE_ID=wrkspc_...
ant models list
```

The flags `--aws-region` and `--aws-workspace-id` carry the same settings. `ant` then calls the Claude Platform on AWS gateway and signs each request with AWS credentials.

**Which AWS credentials are used?**
Anything the AWS default credential chain locates, including `AWS_PROFILE`, keys in the environment and an IAM role.

**My machine sets only `AWS_DEFAULT_REGION`. Is that read?**
Yes. The region defaults to `AWS_REGION` and then falls back to `AWS_DEFAULT_REGION`.

**I exported `AWS_REGION` and `AWS_PROFILE`. Why isn't `ant` using AWS?**
Those variables are common on AWS machines for other purposes, so they don't select AWS by themselves. Add `ANTHROPIC_AWS_WORKSPACE_ID`, pass `--aws-region` or `--aws-workspace-id`, or supply an AWS API key.

**Can I use an API key instead of AWS credentials?**
A key generated in the AWS Console can be set as `ANTHROPIC_AWS_API_KEY` or piped to `--aws-api-key-stdin`. Such a key is valid only in the region it was generated in, so configure that same region.

**Why does `ANTHROPIC_BASE_URL` do nothing?**
AWS credentials go exclusively to the gateway, so `ANTHROPIC_BASE_URL` and `--base-url` are not used. Override the gateway URL with `--aws-base-url` or `ANTHROPIC_AWS_BASE_URL`. Google Cloud behaves the same way, with `--google-cloud-base-url` or `ANTHROPIC_GOOGLE_CLOUD_BASE_URL` as its override.